**Glossary Note: Three Sets of Terms in the AI Fluency Course**

Claude Academy's "AI Fluency: Framework & Foundations" course introduces three short lists of terms early on. They are easy to mix up, since two of them have four items each.

**The four qualities in the definition.** AI Fluency is the ability to collaborate with AI systems in ways that are effective, efficient, ethical, and safe. These adjectives describe how a fluent person engages with AI.

**The four competencies, or "4Ds."** Delegation, Description, Discernment, and Diligence are the core competencies at the center of the AI Fluency Framework. The course structure covers every one of them, alongside key technical and practical concepts.

**The three ways of collaborating.** Automation, Augmentation, and Agency are the key ways in which people collaborate with AI, according to the course. They are introduced in the lesson that follows the introduction, together with the 4Ds.

First letters help keep the lists apart. The competencies all start with D, and the ways of collaborating all start with A. The qualities in the definition are adjectives, three beginning with E and the last being "safe."

A quick check shows the difference. Discernment is one of the 4D competencies, so it is not a way of collaborating. Agency belongs with Automation and Augmentation, so it is not one of the 4Ds. "Ethical" appears in neither of those lists, because it is part of the definition of AI Fluency itself.